A chief of staff rolled out Cowork to the executive assistants and wants evidence of whether it is doing real work, including tasks handled by background agents. Until now she has relied on hallway feedback.

Her organization's Claude Enterprise plan gives access to `GET /v1/organizations/analytics/users` through an API key with the `read:analytics` scope. Each row's `cowork_metrics` object describes that user's Cowork activity. It includes `action_count`, the tool actions completed in Cowork sessions; `connectors_used_count`, the total connector invocations; `dispatch_turn_count`, the completed turns of Dispatch, the background agent; and `distinct_connectors_used_count`, the number of different connectors used.

That last field needs care. When `starting_date` requests a date range, it is approximate, with typical error under 2%, and on aggregated rows where a distinct count cannot be computed it is null.